Renewal risk, patterns in payment failures, gaps in credit notes, LTV broken down by billing cadence, and trial conversion are all billing matters that a user can raise with Claude in ordinary language. The tool for this is the Chargebee plugin, whose entry in the Claude marketplace names those topics and claims that users "get answers immediately".